A platform engineer at an online furniture store has been setting up keyless Claude access by running commands from his laptop. He now wants to move the same script into a nightly pipeline and expects it to behave identically there.

That expectation needs checking. Managing Workload Identity Federation (WIF) resources through the Claude Admin API takes an OAuth token with the `org:admin` scope, and the two ways of getting one carry different permissions.

A token from his own login, obtained in a terminal with `ant auth login --profile admin --admin`, acts as a user. A federated token, obtained when a workload exchanges its identity token under a federation rule with `oauth_scope: org:admin`, acts as a service account. The federated kind cannot perform every WIF management operation. The pipeline can manage federation issuers and workspace-scoped federation rules, but he should not assume that each step that worked under his login will work there.